A seven-role CloudFormation template and a Terraform file make up the Amazon S3 setup for a customer-held bucket under Enterprise Frontier Safeguards (EFS) on Claude Platform. Anthropic's documentation publishes copies of both, and those copies display the full policy of each role. They exist for review only and must not be deployed. The file a customer actually runs comes from the Create in AWS step of the **Connect storage** dialog box.